The prefixes `depl_` and `drun_` mark two related kinds of ID in Claude Managed Agents (beta). An ID that starts with `depl_` belongs to a scheduled deployment, the resource that runs an agent on a recurring cron schedule. An ID that starts with `drun_` belongs to a `deployment_run` record. The platform writes one of these records per trigger attempt, whether the cron schedule or a manual call caused the attempt. A single `depl_` deployment therefore gathers a new `drun_` record each time it is triggered.